# history.md and chronology.md compared

Anthropic's litigation-legal plugin (GitHub repository anthropics/claude-for-legal) keeps two per-matter files that both record events. In the in-house `--matter` mode of the plugin's /chronology skill, the two are described as "Intentionally separate." They overlap, but they do not merge.

| | `history.md` | `chronology.md` |
|---|---|---|
| Nature | Counsel's running log | The advocacy-facing timeline of facts |
| Contents | Decisions, updates, procedural milestones, internal strategy notes | Facts of the dispute, in date order and tagged by significance |

Three illustrative events show how the skill sorts material between the files.

| Event | `history.md` | `chronology.md` |
|---|---|---|
| A hold was issued | Yes, as an internal action | Usually not, because it is not a fact of the dispute |
| The counterparty sent a breach notice on March 14 | Yes, if the intake referenced it | Yes, tagged 🟡 |
| Our reserve recommendation memo was drafted | Yes | No |

The 🟡 tag is the skill's middle significance level, Relevant, which sits between 🔴 Key and ⚪ Background. The breach notice earns it because the notice establishes the counterparty's knowledge. Of the three examples, it is the one that demonstrates the overlap, since it belongs in the chronology and is also logged in the history file when the intake mentioned it.

Separation is the default and is not an absolute bar. Counsel who want events from `history.md` to appear in the chronology can paste them in. Absent that step, the history events stay in their own file.